A newly hired in-house lawyer takes over a fresh lawsuit and worries most about missing something on the calendar. She wants to know which dates to gather on day one. The key dates step of `/matter-intake`, a skill in the litigation-legal plugin in Anthropic's anthropics/claude-for-legal repository, collects four kinds:

- the response deadline, such as an answer, objection or opposition
- the next hearing or conference
- the statute of limitations cutoff, if applicable
- any regulatory deadlines

This is step 9 of the uniform intake, after legal hold and before initial posture. The dates are written as a list under the Key dates heading in the matter's `matter.md` file, and Claude shows her that content for correction before writing it.